**Q: I was asked for the text of a member's Claude conversation. I figured I'd pull it from the audit logs in Claude Enterprise. That works, right?**

It won't. Audit logs in Claude Enterprise are metadata-only. They record events, meaning who did what and when across admin and member actions, and they contain no prompts and no completions. When someone asks for content, metadata alone is the wrong answer.

The record that carries conversation content is the Compliance API, available for Claude chat on Enterprise plans other than Public Sector organizations. It also includes audit log events, so one record holds both the content and the metadata. Keep the distinction in mind anyway when a request arrives: audit logs answer "who did what when," and only the content answers "what was said."